**Splitting a task among parallel helpers**

To divide work, a lead agent writes one shared brief and one specific instruction per helper, then keeps going without waiting, because the spawn call hands back helper ids at once. Helpers run alongside the lead with the same task tools and send back their findings when done. In the Claude Cookbook's Python recipe on multi-agent teams under latency pressure and budgets, the tool doing this is `create_subagents`. The shared brief goes in the required string `base_instruction`; the required string array `per_helper_instructions` holds between 1 and `MAX_HELPERS` entries (set to 4 as a cost guard):

```python
{
    "base_instruction": "Find the best settings for our process.",
    "per_helper_instructions": ["Cover the first half.", "Cover the second half."],
}
```